# Worked example: a 60-day Claude Tag retention period meets three conversations

An Owner on the Enterprise plan saves 60 days in **Retention period for Claude Tag sessions**, the setting that deletes inactive sessions (Anthropic's records of Claude's work in Slack). Removal can start within an hour of that save and take up to 30 additional days. If the Owner turned Claude Tag off the next morning, deletion would continue.

**A design thread people only reread.** Its last message was 90 days ago, though teammates open it weekly. Viewing doesn't count as activity, so the session can be deleted. A message, reaction, edit, or button click reaching Claude, or Claude working in the session, would have counted. After deletion, the old thread may need a mention before Claude answers again. The same goes for a channel with **Respond automatically** on.

**A busy thread with a side task.** Months ago Claude started a separate session for part of the job. Only that session's own activity counts for it, so it can disappear while the thread stays lively.

**An archived project channel.** Archiving deleted nothing. Claude doesn't respond while the channel is archived, and unarchiving picks up its memory, routines, and sessions. The 60-day period still applies, though, so sessions inactive for longer than that can be gone by the time someone unarchives.

**Cleanup the team may face afterward:**

- Members may need to allow their personal connectors in a channel again.
- A paused routine that ran in a deleted session may need setting up again.
- Work that a session hasn't pushed from a self-hosted runner can be lost.